**Subsidiary, accounting and nexus tools in the NetSuite listing for Claude**

`ns_getSubsidiaries`, `ns_getAccountingBooks`, `ns_getAccountingContexts` and `ns_getNexusIds` are four tools included in the NetSuite listing in the Claude marketplace. Each name starts with `ns_get` and ends with the thing it refers to: subsidiaries, accounting books, accounting contexts and nexus IDs. The listing's stated purpose is connecting Claude to NetSuite data for analysis and insights.